New installs of a Claude Enterprise MCP tunnel leave the forward proxy steps once the proxy is configured. One begun by adding a cluster or host picks those steps up where they stopped; otherwise it follows the Helm or Docker Compose setup. The other two cases stay for token revocation, a review of the tunnel's certificate authorities and the tunnel client's `doctor` check. A stack that is running gets there by applying the change. A failed setup, which takes priority over every other case, gets there after Run setup again passes.